**`OAuth token refresh failed` after an unanswered login refresh**

`OAuth token refresh failed` is what Claude Code reports when it stops Remote Control because the login service still isn't answering at the moment the connection's credential expires. Claude Code asks that service to refresh your saved claude.ai login. A refresh gets no answer when the service can't be reached, the request times out, or the service fails without rejecting the login. Until the current credential expires, Claude Code keeps Remote Control running and tries again. Versions before v2.1.238 stopped Remote Control after a single unanswered refresh.